Someone who has finished the Claude Academy course "Introduction to Claude Cowork" and wants to learn how to use Claude on every surface, and not just in Cowork, can continue with "Claude 101". The two are companion courses. The Cowork course centers on delegating real work beyond chat, and "Claude 101" takes in the use of Claude across all of its surfaces.